**`paths` and `document_ids` in `BetaBrowserFileUploadInput`**

In the beta Messages API of the Claude platform, these two fields name the files for the browser `file_upload` tool. `paths` holds file paths on the browser executor's filesystem. `document_ids` holds references to files the harness has staged, for deployments where the browser executor cannot read the caller's filesystem.

```
document_ids: optional array of string or null   (minItems: 1)
paths: optional array of string or null          (minItems: 1)
```